"Scope it" is the first check in the fictional example `test-failures.md` triage reference of Anthropic's On-Call Kit. It asks the metrics source for the failure rate by pipeline over the last 6 hours and compares that with the same window yesterday. The comparison establishes whether one pipeline or all are affected, and whether one test or many. The file writes the query this way, with `{{metrics}}` standing for the metrics source:

```
(query: {{metrics}} → ci.test.failure_rate by pipeline)
```